`ANTHROPIC_AWS_WORKSPACE_ID` (flag form `--aws-workspace-id`) selects Claude Platform on AWS in the Anthropic CLI, `ant` 1.42.0 or later (`ant apply` needs a newer version). Two other inputs select it too: the `--aws-region` flag and an AWS API key. The `AWS_REGION` variable doesn't do so alone. The standard setup pairs it with the workspace ID:

```sh
export AWS_REGION="<region>"
export ANTHROPIC_AWS_WORKSPACE_ID="<workspace-id>"
```

With flags, the equivalent pair is `--aws-region` and `--aws-workspace-id`.